**Our frontend never sees the request. Can it still show attribution?**

*The browser only receives Claude's Messages API reply. Do we need to ship the original `search_result` blocks too, just to label where an answer came from?*

No. Each `search_result_location` citation repeats the `source` and `title` you set on the search result, so the reply alone is enough for a label. The types differ, though: `source` is always a string, and `title` is a string or null. A fallback handles the null case, shown in Python:

```python
label = citation["title"] or citation["source"]
```

Remember that `source` is whichever stable string you supplied. An internal identifier such as `kb://article-1234` comes back in that form and isn't a web link.